The dpa-review skill in the privacy-legal plugin (Anthropic's claude-for-legal repository) begins its core-terms check of a Data Processing Agreement with roles, processing scope and subprocessors. On roles, it looks for a clear controller/processor designation that matches reality; a common fight is a counterparty label such as "joint controller" that doesn't. On scope, it wants processing limited to documented instructions and defined purposes, and it watches for open-ended expanders like "and related purposes". On subprocessors, it expects a disclosed current list and a defined change mechanism, where the dispute is blanket approval vs. veto vs. notice-only.